**Planning next year's roadmap around Claude Sonnet 5**

A product manager at a hotel-booking startup is scheduling engineering work through 2027. The concierge chat runs on `claude-sonnet-5`, and she wants to know whether a model swap is urgent or can wait behind two feature launches.

The lifecycle dates answer her. Claude Sonnet 5 came out on June 30, 2026, and its status is Active (legacy): it has been succeeded, yet it is still available. Its retirement will come not sooner than June 30, 2027, which is an earliest possible date rather than an announced shutdown day.

The concierge can therefore keep running for now. Anthropic does suggest considering a move to Claude Sonnet 5.6, the current Sonnet model, and publishes a migration guide covering what changes from Claude Sonnet 5. She books time to read it and test well ahead of mid-2027.